# Comparison: One Skill or One Skill Version in the Claude Skills API

Two kinds of single item can be addressed in the Claude platform's Skills API: a skill, and a version of a skill. Both have a Get operation and a Delete operation. They differ in the path, because the API keeps skill-level endpoints under `/v1/skills` and version-level endpoints under `/v1/skills/{skill_id}/versions`.

| | A single skill | A single skill version |
|---|---|---|
| Base path | `/v1/skills` | `/v1/skills/{skill_id}/versions` |
| Get operation | Get Skill | Get Skill Version |
| Get call | **GET** `/v1/skills/{skill_id}` | **GET** `/v1/skills/{skill_id}/versions/{version}` |
| Delete operation | Delete Skill | Delete Skill Version |
| Delete call | **DELETE** `/v1/skills/{skill_id}` | **DELETE** `/v1/skills/{skill_id}/versions/{version}` |
| Placeholders in the path | `{skill_id}` | `{skill_id}` and `{version}` |

**What the two have in common.** Within each column, getting and deleting use an identical path, and only the method changes. Get Skill and Delete Skill both point at `/v1/skills/{skill_id}`. Get Skill Version and Delete Skill Version both point at `/v1/skills/{skill_id}/versions/{version}`.

**Where they differ.** A skill is reached with one value, its `skill_id`, placed directly after `/v1/skills`. Reaching a version takes two values: the `skill_id`, followed by the word `versions` and then the `version`.

The two DELETE calls are separate operations whose paths start the same way. A DELETE whose path stops at `{skill_id}` is Delete Skill, whereas one that continues through `/versions/{version}` is Delete Skill Version.